**Reference card: which Claude searches put typed terms in the request URL (Claude Enterprise with CMEK)**

A customer-managed encryption key (CMEK) encrypts much of a Claude Enterprise organization's data, such as chat content and attachments. Search terms have an exception. Certain searches place what a member types into the request URL, the address the client calls, so those terms might be recorded in logs outside your key.

Searches that behave this way include two groups.

| Search | Where | Terms in the request URL? |
| --- | --- | --- |
| Boxes that look up items such as projects, artifacts, or members by name | Web and apps | Yes |
| Search panel in the side menu (one of the lookup boxes) | Mobile apps | Yes |
| Chat search | Claude for iOS earlier than 1.260916 | Yes |
| Chat search | Claude for iOS 1.260916 or later | No |
| Chat search | Claude for Android earlier than 1.261123 | Yes |
| Chat search | Claude for Android 1.261123 or later | No |

**Reading the table**

The chat search rows depend on the app version, and the two platforms have different thresholds: 1.260916 for iOS and 1.261123 for Android. Updating an older app to its threshold or beyond keeps chat search terms out of the URL.

The lookup rows carry no version condition. Typing a project's name into a lookup box on the web sends that name in the URL. So does typing a colleague's name to find a member, or typing into the mobile side menu's search panel. The version numbers above apply to chat search only.